**Three signals that make a legal skill look current, compared**

The freshness guide for community authors of legal-builder-hub, a plugin in Anthropic's claude-for-legal repository, addresses three ways a skill's bundled legal references can appear up to date when they are not.

| Signal | What it seems to say | What the guide says |
|---|---|---|
| Unchanged files | Nothing needs updating | Byte-identical files look current to a commit-based updater forever |
| A recent `last_verified` date | The author just checked the references | A date bumped without re-verifying is worse than a stale one |
| `freshness_category: stable` | The content barely changes | The label should be used rarely |

**Unchanged files.** A skill last touched two years ago can keep shipping a retired regulation. The user is harmed on invoking the skill and relying on that content, not at install, where a warning was read and later forgotten.

**A bumped date.** `last_verified` is the frontmatter field for when the author last confirmed the references. A stale date is honest about what the author did, whereas a bumped date is a claim the user relies on. For that reason the guide ranks a skill that keeps advancing the date without actually re-verifying below one that lets it lapse.

**The stable label.** `freshness_category` classifies how fast content moves, and `stable` is its slowest value. It suits a skill bundling the text of a doctrine, like the elements of promissory estoppel, or the structure of a framework, like the FRCP discovery timeline shape. Specific rule text, thresholds, forms and procedural deadlines do not qualify even when the underlying doctrine is stable, since the bundled artifact is the thing that goes stale. The guide's rule for unclear cases is "If in doubt: not stable."